# Questions and answers: refused requests and missing data in Claude for Government

These answers concern Admin Console settings on the **Config** page of the Claude for Government admin portal.

**Requests to the Organization Analytics connector are refused. Why?**
Look at the **Organization Analytics connector** setting. It is off by default, and requests to the connector are refused in that state. Turning it on makes the connector available to organization owners in Claude Desktop.

**Compliance API requests started being refused, yet the keys still appear. Is that a fault?**
That is the expected result of the **Compliance API** setting being off. The setting is on by default and controls whether the API is available. Existing keys remain listed while it is off so that someone can revoke them.

**Can an organization owner switch the Compliance API back on?**
No. The setting is read-only for organization owners, and a tenant administrator has to make the change.

**How does a tenant administrator read usage for several organizations with one key?**
Turn on **Tenant usage keys**, which is off by default. It lets tenant administrators create keys that read usage and estimated cost across organizations.

**One organization is absent from what a tenant usage key returns. What should be checked?**
See whether **Tenant usage keys** was saved as off for that organization, because doing so excludes it from what the keys read. The exclusion does not apply when the tenant has locked the setting on.

**Does that exclusion keep tenant administrators from seeing the organization's usage?**
It does not. Turning **Tenant usage keys** off leaves the organization's usage visible to tenant administrators.